**How many packages does a console tracer provider for Claude calls need?**

*I'm guessing the provider, the span processor and the console exporter each ship in their own npm package. I only want to watch Anthropic TypeScript SDK spans scroll by while I develop. What do I import?*

All three classes are exported by `@opentelemetry/sdk-trace`. They fit inside each other: the `ConsoleSpanExporter` is given to a `SimpleSpanProcessor` as `exporter`, and the processor goes in the `spanProcessors` array of the `TracerProvider`.

```typescript
import { trace } from "@opentelemetry/api";
import {
  ConsoleSpanExporter,
  SimpleSpanProcessor,
  TracerProvider,
} from "@opentelemetry/sdk-trace";

const provider = new TracerProvider({
  spanProcessors: [new SimpleSpanProcessor({ exporter: new ConsoleSpanExporter() })],
});
trace.setGlobalTracerProvider(provider);
```

After registration, every span is printed to the console. Do the registration before the first call that you want traced.